**`promptCache` for mods**

`promptCache` reports on the prompt cache to a mod, the plugin code that extends Claude Code through `$` calls and hooks. It tells whether the cache is warm, when it expires and why it last missed. Claude Code 2.1.333 (November 30, 2026) added it in two places, `$.session.usage()` and `session.measure`.